**Support reply: "My session create call returns 400 since we locked down networking"**

Thanks for the details. Your Claude Managed Agents (beta) environment now uses `limited` networking, and your agent declares a Model Context Protocol (MCP) server at `https://api.githubcopilot.com/mcp/`. This Python SDK call is the one that fails:

```python
session = client.beta.sessions.create(
    agent=agent.id,
    environment_id=environment.id,
    vault_ids=[vault.id],
)
```

You suspected the token in your vault. Session creation never tests MCP credentials, and it does not test connectivity either. With a bad token or an unreachable server, the session would have started normally, accepted input, and reported the problem through a `session.error` event.

Two MCP-related conditions do block creation:

1. Under `limited` networking, a declared server's host is not allowed by the environment. The result is a 400 error.
2. An organization admin has turned off the MCP connector in the Claude Console, a setting that Amazon Bedrock does not offer.

The timing and the status code point to the first. Either of these changes to the environment's networking resolves it:

- Put the server's host, `api.githubcopilot.com`, in `allowed_hosts`. The check then stays in force for other MCP hosts.
- Set `allow_mcp_servers` to `true`, which switches the host check off.

Your colleagues on other SDKs will see different spellings. The host list is `allowedHosts` in Java and PHP and `AllowedHosts` in C# and Go. The flag is `allowMcpServers` in Java, `allowMCPServers` in PHP, `AllowMcpServers` in C# and `AllowMCPServers` in Go.

If creation still fails afterward, ask your admin whether the connector is on.